**Getting a two-page Word write-up of a company from Claude**

After analyzing a public company with Claude, a user can have the findings condensed into a 2-page Word document by stating the length, format and contents in the prompt. Five parts are worth listing: an executive summary carrying the investment recommendation, a business overview with segment analysis, financial performance, a valuation that compares fair value with the current price, and key risks. The document Claude returns is the investment memo, the deliverable of the Create phase in the single-company workflow.